Teachers at a language school keep asking why some of their Claude requests are refused. The developer's first fix pasted the whole staff handbook paragraph into the refusal, and it arrived cut off mid-sentence.

The school is a Claude Enterprise organization using Inference hooks, where Anthropic asks the school's own AI security server to allow or deny each governed request. The text that the teacher reads comes from `deny_reason` in the verdict. It is a string or null, limited to 500 characters, and anything longer is truncated, which explains the broken sentence.

```json
{
  "action": "deny",
  "deny_reason": "Requests to write final exam answer keys are turned off."
}
```

The end user sees it only when `action` is `deny`; on `allow` it is ignored. On a file frame, the request sent for an uploaded file, the reason might not reach the user.